A wedding photographer in Austria shared her Claude invite link with clients in May 2025 without signing anything. Later she asked herself whether she had agreed to any terms, and whether she could contest a result that she disliked.

Entering the Claude 4 Invite Sweepstakes, Anthropic's 2025 referral drawing, was itself the agreement. Entrants accepted the Official Rules and the decisions of Anthropic, PBC, which were final in all matters. They also waived all right to, and held Anthropic harmless from, any claim, liability, loss, damage (including punitive, incidental and consequential damages) or expense (including attorneys' fees) connected with participation or with the acceptance, use or misuse of any prize. One exception applied: some jurisdictions do not allow limiting or excluding liability for incidental or consequential damages, so the limitation may not apply to every entrant.